Priyanka, a platform engineer at a logistics firm, has locked down what her company's Claude Code runners can reach. Her test script prints all green, but she can't tell whether traffic is truly blocked or whether she typed a wrong address.

Setup for Claude Code's self-hosted Agent Proxy (public beta) handles this by running the egress check script, `egress-check.sh`, twice. The script tests that the proxy answers and that other paths, such as DNS, outside hosts and cloud metadata, are blocked by the runner egress rule, which limits what runners can reach.

1. **Control run, outside the rule.** Paths should be open here, so a line that ends in `is blocked` means either an address to fix or a path her network lacks.
2. **Real run, under the rule**, on a throwaway VM or in a new pod.

She does the control run first.